**`stop_details.recommended_model` on a Claude API refusal**

`stop_details.recommended_model` is a field on a Claude API refusal, a 200 response whose `stop_reason` is `refusal`. It names a model when the fallback model, the one meant to take over the refused request, was rate limited or overloaded. In that situation the fallback model couldn't run, so the refusal came back even though fallback was set up. Rate limiting and overload are not the only cases in which no fallback runs.